An internal auditor reviewing claim files notices one where the money set aside keeps rising in small bumps, each staying just below the amount that would need a manager's sign-off. She wants a name for the pattern and a sense of how a claims rulebook would treat it.

The sample Acme Insurance claims manual, written for a made-up insurer and kept in Anthropic's claude-cookbooks repository, calls this stair-stepping: repeated small reserve increases made to avoid authority triggers. A reserve is the amount recorded for a claim's expected exposure, and each role in the manual has a reserve authority limit. Section 6.3 prohibits stair-stepping and says it is audited monthly. The rule it sets instead is that "Reserves must reflect probable ultimate exposure, not best-case." Under the manual, reserves are reviewed at 30, 60 and 90 days and at any adverse development.